`animation: false` is the Chart.js option that the build-dashboard skill recommends for dashboards containing many charts. Setting it in the Chart.js options disables chart animations. The advice is conditional: it is aimed at chart-heavy dashboards, and it is one of the skill's chart performance guidelines. The build-dashboard skill belongs to the data plugin in Anthropic's knowledge-work-plugins repository and builds interactive HTML dashboards.

```javascript
animation: false
```